Which storage should hold Terraform state? A two-person team building an audiobook-discovery assistant has been keeping `terraform.tfstate` beside its code and wants a proper home for it before adding more Claude Platform resources.

For the Anthropic Terraform provider (`anthropics/anthropic`), these remote backends are suitable examples:

- S3 with a KMS key and least-privilege IAM
- GCS with a customer-managed key
- HCP Terraform

Whichever the team picks has to be encrypted, versioned, access-logged and access-controlled, with locking, and only the pipeline that applies the configuration should be able to read it. The Git repository isn't an option, since `.tfstate` files are never committed. HashiCorp's "Manage sensitive data" guide covers the remaining practices.